Artifacts, in a `/claude-api hillclimb` eval, are the visual or structured items that a Claude app's flow consumes or produces: input images and PDFs, computer-use screenshots, generated HTML, SVG or plots, and files the model wrote. A human reviewing a case should be able to look at the items themselves, since a filename alone is not enough. With the full viewer they render in the Transcripts tab; otherwise the reviewer opens them from the referenced path.